Automatic JavaScript rendering, anti-bot handling and proxy rotation are described as built-in features of one web plugin in the Claude plugin marketplace. That claim comes from the listing for Firecrawl, which lets Claude Code search the web, map the structure of a site, crawl a whole site or scrape one page.